A `tool_removal` block withdraws a tool partway through a Claude conversation (beta). This Python SDK request declares `get_weather` in `tools`, then removes it by name after the user turn. Because `tools` is not edited, earlier turns stay byte-identical and the prompt cache still hits.

```python
client = anthropic.Anthropic()

response = client.beta.messages.create(
    model="claude-opus-5-6",
    max_tokens=1024,
    betas=["inline-tools-2026-09-15"],
    tools=[
        {
            "name": "get_weather",
            "description": "Get the current weather for a location.",
            "input_schema": {
                "type": "object",
                "properties": {
                    "location": {"type": "string", "description": "City name"},
                },
                "required": ["location"],
            },
        },
    ],
    messages=[
        {"role": "user", "content": "Say OK."},
        {
            "role": "system",
            "content": [
                {
                    "type": "tool_removal",
                    "tool": {"type": "tool_reference", "name": "get_weather"},
                },
            ],
        },
    ],
)
```